**We sort thousands of short support emails into three buckets. Which model ID and settings make sense on the Claude API? I'm using Python.**

Use Claude Haiku 5.5, whose ID is `claude-haiku-5-5`. Among current Claude models it is both the fastest and the most cost-effective, which fits ticket routing well. Set its effort level to `low` through `output_config`: at that setting, Claude Haiku 5.5 handles simple, high-volume requests such as classification.

```python
import anthropic

client = anthropic.Anthropic()

classification_prompt = "..."  # your ticket classification prompt

message = client.messages.create(
    model="claude-haiku-5-5",
    max_tokens=2048,
    output_config={"effort": "low"},
    messages=[{"role": "user", "content": classification_prompt}],
)
```

Three buckets of short emails is a simple case. If the job later demands deep subject matter expertise, a large volume of intent categories, or complex reasoning, you may opt for the larger Sonnet model.